Each time Jonas starts a fresh session with Claude on his web shop's codebase, the question of how to build the project comes up again. He would like the answer to be waiting next time.

Writing it into the project's CLAUDE.md file is what the claude-md-improver skill's update guidelines recommend. The skill is part of Anthropic's CLAUDE.md Management plugin, and its guidelines list discovered commands and workflows as content worth adding, because recording them saves future sessions from discovering them again. Their example is a Build section that pairs each command with a short note on what it does:

```markdown
## Build

`npm run build:prod` - Full production build with optimization
`npm run build:dev` - Fast dev build (no minification)
```

Jonas follows the same shape with his own project's commands, one line for each.